**`completed` with `fail` in a plugin's `content_scan`**

In the Plugins API, a `content_scan` that is `completed` with `fail` means the content scan finished and its result blocks the plugin version. The `reason` field of the object gives the main concern. You have two ways forward. One is to change the files and store a new version. The other is to accept the concern, which is done by allowing the failed scan in claude.ai.